Aisha comes from a team that annotates nearly every line of code. Her patch to Anthropic's Rust SDK explains each step, mentions how another language's SDK does the job, and adds a usage paragraph to the project's front page.

The anthropic-sdk-rust `CLAUDE.md` says to write no comment by default and to prefer a clearer name. A needed comment is a line or two stating a non-obvious why. It never restates the code, narrates its history, records tracked work or notes what another SDK does.

Public API does get a doc comment, which is updated when the behavior changes. Documentation isn't added to `README.md`: its only documentation link is the one to the docs site, and documentation goes there. Aisha removes the step-by-step comments and the `README.md` paragraph, and she keeps the doc comment on her public method.